A job-training director named Olu is about to send his placement spreadsheet to the Claude app with a one-line request: "Make some charts." He has not said who will look at them or why, and his funders and instructors care about different things.

Two kinds of context should go to Claude alongside the program data. The first is the audience: board members, funders or staff. This shapes the complexity and emphasis of the visualizations. The second is his key questions: what decisions the visualizations will inform, and what patterns he wants surfaced. Olu might write, "These charts are for funders deciding on renewal; show whether completion is improving by quarter." If those notes already exist in a file, he can click the (+) button in the chat bar and browse for it.